In a library's book-reservation service, most replies report success and a few report problems. The developer keeps two separate response classes for Claude, one with an error list and one without, and has to guess before each call which one to send.

One class can cover both cases. Claude structured outputs make the response follow a JSON schema, and in the Anthropic Python SDK that schema can come from a Pydantic model passed as `output_format` to `client.messages.parse()`. Such a model can declare an optional, nullable field with a default of `None`:

```python
from pydantic import BaseModel


class APIError(BaseModel):
    code: str
    detail: str


class APIResponse(BaseModel):
    status: str
    errors: list[APIError] | None = None
```

The type `list[APIError] | None` allows either a list of errors or no value, and `= None` sets the default. A successful reservation fits the class as well as a failed one does.